**Q: I'm putting together an onboarding list for developers joining our Claude project. What learning material does Anthropic point to, and how do I decide who gets what?**

The Claude Platform documentation lists five learning resources, and each serves a different need:

- **Quickstarts** are deployable applications built with the Claude API: https://github.com/anthropics/claude-quickstarts
- **Courses** are step-by-step lessons on building with Claude: https://academy.claude.com/courses
- The **Claude Cookbook** has replicable code samples and implementations: https://platform.claude.com/cookbook
- **Use case guides** are in-depth production guides for common use cases: https://platform.claude.com/docs/en/about-claude/use-case-guides/overview
- The **Glossary** covers key terms and concepts: https://platform.claude.com/docs/en/about-claude/glossary

Send someone who wants lessons to the Courses, someone who wants code to the Cookbook or Quickstarts, and someone preparing a production build to the use case guides.